**Questions and answers about the Vanta connector plugin's tools**

*What is the Vanta connector?*
It is a Claude marketplace plugin for reading from and managing a trust management program within Vanta. Its listing on claude.com names the tools, meaning the individual operations, that it offers.

*Which listed tools deal with privacy and data?*
Two carry "PrivacyAssessment" in their names: `createPrivacyAssessment` and `createPrivacyAssessmentVersion`. Three begin with `createData`: `createDataController`, `createDataInventoryCustomFields` and `createDataSubjectRequest`. The group also includes `createControllerProcessingActivity` and `createProcessorCategoryOfProcessing`.

*Does the plugin list anything for Vanta's knowledge base?*
Yes. The listing includes `addKnowledgeBaseResource` and `addKnowledgeBaseTags`.

*And for the answer library?*
The names that mention it are `addPendingAnswerLibraryQuestionAnswers`, `approvePendingAnswerLibraryQuestionAnswers` and `addAnswerLibraryTags`.

*Are there other tag tools?*
Besides the two tag tools already named for the knowledge base and the answer library, the Vanta connector lists `createTagCategories` and `addTagsToCategory`.

*Does Anthropic vouch for these tools?*
The listing says that it cannot verify them. In its words, "Anthropic does not control which tools developers make available and cannot verify that they will work as intended or that they won't change."

*What does the listing ask of users as a result?*
It warns them to use plugins only when they trust the developer.

*Will every user have each tool named here?*
Not necessarily, since the tools on offer vary with the user's permissions and with the features enabled for the connected organization.